Lena is writing up a timeline after a staging outage. A teammate handed in a service token last week, and she needs to establish whether it was ever switched on for real requests or was still waiting for approval.

In the Compliance API activity feed (`GET /v1/compliance/activities`), the event to find is `ccr_agent_proxy_provisioning_link_enabled`. It means that an organization owner enabled a credential that had been submitted through an agent proxy provisioning link, a one-time link for teammates who lack the owner role. Submission had created a disabled rule; enabling switched that rule to enforce, and the credential now takes traffic.

The activity names the rule in `rule_id`, for example `"apr_01HX..."`, and also carries `credential_id`, `link_id` and `profile_id`. Lena matches `credential_id` to the token in question, and the optional `created_at` field places the event on her timeline.